### Receiving tool input fragments as they are generated

A coding assistant written in Python may want to show a file's contents while Claude is still composing the tool call that carries them. On the Claude API, that behavior is called eager input streaming, and it is enabled tool by tool. A manual streaming loop adds `"eager_input_streaming": True` to every user-defined tool definition. Functions given to the beta tool runner are decorated instead:

```python
@beta_tool(eager_input_streaming=True)
def write_file(path: str, contents: str) -> str:
    """Write text to a file at the given path"""
    ...
```

Validation of the input then becomes the client's job, since the server skips it.